**I'm new to MCP Apps in Claude. What does "view" mean, and where can one appear?**

A view is one rendered instance of your MCP App's UI in Claude. On the web and in Claude Desktop, Claude shows a view in one of three places:

* **The conversation**: the view appears inline.
* **The side panel**: the view appears in a panel next to the conversation, and the conversation stays visible.
* **Full screen**: the view fills the chat area.

You can't count on the second place everywhere, because the side panel isn't available in every organization or conversation.